At a terminal, the fewer Anthropic variables your shell has, the more predictable Terraform's Claude API credential is. The Anthropic Terraform provider searches for credentials in a lookup order, and anything earlier in that order, `ANTHROPIC_API_KEY` for example, beats a login; unset it. With those variables gone, the provider uses the active profile without being told to, and the active profile is the one made by your latest `ant auth login`.